**The accountant who stays on every project**

The lead of a drone-inspection reporting tool wants only her three engineers attached to the project's workspace, its separate area within the company's Claude Platform organization. The company accountant and the CTO also have access, and she can't remove either one.

Their access is inherited from organization roles. The CTO is an organization admin, which automatically brings Workspace Admin access to all workspaces. The accountant is an organization billing member, which automatically brings Workspace Billing access, a role for viewing workspace billing information that can't be assigned by hand. As long as they hold those organization roles, organization admins and billing members cannot be removed from any workspace. The restriction is tied to the organization role, so nothing inside the workspace changes it. Organization users and developers, like her engineers, are added explicitly and can be removed on the Members page.